Webhook-driven wake, in which a webhook starts a self-hosted Claude Managed Agents worker, depends on a signing key in the format `whsec_...` for signature verification. Its home is the `ANTHROPIC_WEBHOOK_SIGNING_KEY` environment variable. The Anthropic SDK looks there automatically when `client.beta.webhooks.unwrap()` is called, so the handler's code doesn't have to hand the key over. The key is relevant only to setups that use webhook-driven wake.